Spilling to a file is how Claude Managed Agents began treating very large tool results on May 19, 2026. It applied to outputs from `agent_toolset` tools and from MCP tools that exceeded 100k characters, about 25k tokens. The full output was written automatically to a file in the sandbox. In its place, the model received a truncated preview together with the file path, and it could read the complete content from that file.